**Q: I listed one folder under Allowed workspace folders in Claude for Government. That means Claude can't read anything else on the laptop, right? And do I have to list every subfolder?**

You don't need to list subfolders, because each folder you list includes its subfolders. The first assumption is wrong, though. **Allowed workspace folders** controls which folders members can pick as a project folder in Claude Desktop. It does not stop the shell commands that Claude runs in a Code session from reading files elsewhere on the device. What confines those commands depends on the operating system, so don't treat the folder list as a read boundary for shell commands in Code sessions.